**Turn by turn: what a Claude conversation with images actually sends**

Consider a furniture-assembly helper built on the Claude Messages API with the Anthropic Python SDK and `claude-opus-5-6`. The user adds one photo per turn. Each request in a multi-turn conversation or agentic workflow resends the full history, so the form in which an image is stored decides what crosses the network.

| Turn | History with base64 sources | History with file sources |
|---|---|---|
| 1 | bytes of photo A | one `file_id` |
| 2 | bytes of A and B | two `file_id` values |
| 3 | bytes of A, B and C | three `file_id` values |

In the middle column, photo A is transmitted in full three times. A growing conversation can therefore see significantly larger requests and higher latency. In the right column, the payload stays small however many images accumulate, because a `file_id` is only the identifier that the Files API returns for an upload.

Getting that identifier takes one call per image:

```python
import anthropic

client = anthropic.Anthropic()

with open("vision-example.jpg", "rb") as f:
    file_upload = client.files.upload(file=("vision-example.jpg", f, "image/jpeg"))

image_block = {
    "type": "image",
    "source": {"type": "file", "file_id": file_upload.id},
}
```

The three items of the `file` tuple are the filename, the file object opened in binary mode and the media type. The `.id` attribute of the result goes into `file_id`, and subsequent messages can reference it many times with no base64 encoding step.

One condition applies. Amazon Bedrock and Claude Models on Google Cloud (Google managed) take only base64 image sources, so the right column is not available there.